**Q: Once a campaign exists, I can keep managing it by chatting with Claude through AdWhispr Ads, correct? Or is the plugin launch-only?**

Correct, it goes beyond launching. The AdWhispr Ads plugin for Claude lets you do ongoing management conversationally: you can read ad performance, adjust budgets, and pause or resume campaigns. Resuming matters from the start, because the plugin's marketplace listing says every campaign is created paused and nothing spends until you explicitly resume it. Its tool list includes `get_account_performance`, `list_campaigns`, and `pause_campaign`.